Halfway through a homemade OpenSSL script, a developer at a bookstore chain wonders whether the software linking claude.ai to the stock-lookup MCP server could generate its certificates itself.

It can. The tunnel stack of a Claude Enterprise MCP tunnel includes a setup component. Given a setup token from an Owner, that component creates a certificate authority (CA) and the server certificate that the proxy, `mcp-proxy`, needs. It then adds the CA to the tunnel through the tunnel certificate API, which is in beta.

Two consequences come with this route. The CA key is in the deployment, and whoever holds the setup token can add or revoke a CA on the tunnel. The option fits only when the key may be in the deployment and the deployment can have the token and reach `api.anthropic.com`. The Owner creates the token under **Setup tokens** on the tunnel's page and sends it through the organization's secrets manager.